**Creating the Anthropic resources an EKS pod needs**

Three resources on the Anthropic side let an EKS pod authenticate to the Claude API through Workload Identity Federation: a federation issuer, a service account and a federation rule. One route is to submit their values to the Admin API. The guided route creates all three for you. Go to `platform.claude.com/keys/workload-identity` in the Claude Console, which is the Workload identity page, press **Connect workload**, and pick the tile labeled **AWS**.